Claude Cowork, the delegation mode of the Claude desktop app, often meets users who arrive with habits from Chat. Their first instinct is to type a question, see what comes back, send a follow-up and iterate. That pattern works in Cowork too. Users get the most out of Cowork, though, when they bring it work they would normally do themselves, not work they would normally ask about.